# Dialogue: two engineers plan a multi-language rollout of Claude Managed Agents on Amazon Bedrock

**Ines:** Our services are in Python, C#, PHP and Go. Does the beta of Claude Managed Agents on Amazon Bedrock mean new dependencies?

**Tomás:** No. The client ships inside the SDK packages that we already use for Claude in Amazon Bedrock. We upgrade them with the package manager, and new projects install the latest version. A service without an SDK can use the REST API reference that AWS's guide to Claude Managed Agents links to.

**Ines:** What does the Python setup look like?

**Tomás:** Two statements:

```python
from anthropic import AnthropicBedrock

client = AnthropicBedrock()
```

It picks up credentials from the default AWS credential chain and calls `https://bedrock.{region}.amazonaws.com/anthropic`.

**Ines:** Are the resource names alike across languages?

**Tomás:** Not quite. C# has `client.Beta.Agents`, `client.Beta.Sessions` and `client.Beta.MemoryStores`. PHP has `$client->beta->agents`, `$client->beta->sessions` and `$client->beta->memoryStores`. Go adds a level: `client.Beta.Bedrock.Agents`, `client.Beta.Bedrock.Sessions` and `client.Beta.Bedrock.MemoryStores`. Java adds one too, as in `client.beta().bedrock().sessions()`.

**Ines:** And if a client can't obtain the IAM role's credentials?

**Tomás:** Upgrade the SDK before anything else. If the trouble remains, export a profile's credentials with AWS CLI version 2, putting your own profile name in place of `my-profile`:

```bash
eval "$(aws configure export-credentials --profile my-profile --format env)"
```

**Ines:** Any catch?

**Tomás:** Two. Within that shell the exported credentials override `AWS_PROFILE`. Once they expire, you have to run the command again and also restart the program.